**Fable 5 and Fable 5.1 share an input price. Why do cache hits differ?**

*Both list $10 / MTok for base input, so I expected identical prompt caching costs.*

Cache reads are priced as a multiple of base input, and the multiple depends on the model. Claude Fable 5 uses the standard 0.1x, giving $1 / MTok. Claude Fable 5.1 uses 0.025x, giving $0.25 / MTok.

Three rates exist across Claude models:

- **0.025x:** Claude Fable 5.2, Claude Mythos 5.2, Claude Fable 5.1 and Claude Mythos 5.1 (the Mythos models have limited availability).
- **0.05x:** Claude Opus 5.6, Claude Opus 5.5, Claude Sonnet 5.6 and Claude Sonnet 5.5.
- **0.1x:** all other models.

No single cache-read figure covers the whole lineup, so look up the rate for each model version.